**After a few months of scheduled runs, what happens to all those session transcripts? Do they get cleared automatically?**

They stay until you delete them. Sessions in Claude Managed Agents are stateful resources, and their transcripts persist until the developer removes them, which includes sessions that a scheduled deployment (beta) starts on its cron schedule. Managed Agents, scheduled deployments included, is not eligible for zero data retention (ZDR). There is one exception to that rule: self-hosted Managed Agents under Legacy ZDR. If you don't want old transcripts from recurring runs to accumulate, deleting them is a task for your application.